**Migration note: retiring a polling login in a desktop app**

*Old design.* The desktop app opened a Sign in with Claude (beta) link, the back end received the callback, and the app polled until a session appeared.

*Why it has to go.* A matching `state` shows that a callback answers a request, but it doesn't show who approved. An attacker can start a sign-in in their own copy of the app and send the link to a colleague. When the colleague approves, the attacker's app is signed in as that colleague. The sign-in must end on the device where it began.

*Option A: the app runs the sign-in.* The app creates and stores `state`, `nonce` and the code verifier, opens the authorization URL in a browser, receives the callback and checks `state` and `iss`. As a public client, one with no client assertion, it also exchanges the code, validates the ID token and creates or links the account. Desktop and CLI apps can use a local redirect URI. A mobile version can use its own HTTPS redirect URI that opens the app, and if a browser opens that URI instead, its server discards the code and redirects to an error page.

*Option B: the app opens our login page.* The page becomes the app's OAuth server, as RFC 8252 describes. The app sends its own `state` and code challenge. The page hands back nothing but a single-use code, by redirecting to a registered URI that the app receives on the device. The match on that URI is exact, apart from a local URI's port, and an HTTPS URI that opens in a browser gets the same discard-and-error treatment. The app checks `state` and redeems the code with its verifier.